**We're drafting an MCP proposal that replaces an older one. How do we show the link between them? Do we rewrite the old document?**

Put the link in the new document's header. A Model Context Protocol (MCP) Specification Enhancement Proposal (SEP) that replaces an earlier SEP carries a `Supersedes:` line in its header, and the earlier SEP's status is set to `superseded`, meaning replaced by a newer SEP. The sponsor is the one who sets `superseded`.

Don't rework the older proposal's design to match yours. If it reached Final, it is a frozen record of the design as accepted, and the `Supersedes:` line together with the status change is what records the replacement.